**Letting users save their Claude Desktop data as a zip file**

An administrator who wants users of Claude Desktop on third-party (3P) to write their data to a zip file has two keys to turn on, both under `claudeAiImport`. The first is `enabled`, without which export doesn't work. The second is `exportEnabled`, which gives users the export itself. Users can put the file in any location where they're able to save files. No encryption protects it: an API key or password that appears in a session, a skill, or other exported content goes into the zip file unchanged.